Hannah, a nurse, pays for Claude through the App Store on her iPhone. A friend gave her Claude time as a graduation present, and she wants to add it today, nervous that it might lapse if she leaves it sitting.

She can't redeem it yet. Anyone with an active subscription through the iOS App Store or Google Play Store has to wait until that subscription ends before redeeming a Claude gift subscription. The gift won't expire while she waits, and she can redeem it once the mobile subscription is over. At that point she needs to use the web, because gifts can't be redeemed in the mobile app: she signs in to Claude in a browser and enters her code at claude.ai/gift/redeem, or clicks "Redeem your gift" in the email.